**Q: I'm new to this, so sorry if it's obvious. Besides campaigns, profiles and metrics, does the Klaviyo plugin for Claude have anything for my account info, my catalog or pictures?**

It has one tool for each. The Klaviyo plugin in the Claude marketplace includes `get_account_details` for account details, `get_catalog_items` for catalog items, and `upload_image_from_url` for images. As its name indicates, the image tool uploads an image from a URL, and it is the only image tool on the list. These three stand alongside the Klaviyo plugin's tools for campaigns, events, metrics, flows, lists, segments and profiles, which bring the listed total to 24.